**Restarting the stack from a terminal used for client work**

Suppose you exported a base URL and credentials in a shell earlier in the day, and now you use that same shell to run Docker Compose for a self-hosted Claude Managed Agents stack. Compose forwards the exported values, and your server adopts them for its model calls. Avoid this by removing the three variables before any Compose command in that shell:

```bash
unset ANTHROPIC_BASE_URL ANTHROPIC_API_KEY ANTHROPIC_AUTH_TOKEN
```